**Why the first line of a Claude Code stream may not be the session metadata**

A program reading `claude -p --output-format stream-json` output may see other events before the `system/init` metadata event, and two situations explain it. If a `SessionStart` or `Setup` hook is configured, its execution is reported live through `hook_started`, `hook_progress`, and `hook_response` events. If `CLAUDE_CODE_SYNC_PLUGIN_INSTALL` has been set, `plugin_install` events can also come first. Absent these startup events, Claude Code's stream begins with `system/init`.